**Q: How full should each page be? I'm drafting an initiation report with the template from Anthropic's financial-services repo, and my instinct is to leave plenty of breathing room.**

The initiating-coverage report template in anthropics/financial-services points the other way. It describes professional equity research as "EXTREMELY information-dense" and sets a target of 60-80% page coverage with minimal white space. Every page should be packed with interspersed text, charts and tables.

There is a count to work with as well: each page should hold 2-4 distinct elements, where an element is a table, a chart or a text block. Charts go inline, embedded in the text paragraphs.